"Deploying Claude across financial services," an Anthropic article from May 5, 2026, pairs each Claude product with a kind of work at financial firms. Claude handles chat and research. Claude Cowork takes on project-level work that spans files and apps. Claude Code serves quantitative and engineering teams. Claude for Microsoft 365 covers the hours spent in Excel, PowerPoint, Word, and Outlook. The Claude Platform and Claude Managed Agents are for building and deploying custom applications and agents.